**Q: I set the model name in my eval's request config. Surely that's the model that answers? Why would I check?**

The request says what you asked for, while the response says what served it, and the two can differ through a provider fallback or a capacity reroute. In a Claude API eval, start with a smoke case (a quick trial run of one case) and read the `model` field from the response. After that, assert on the field for every call the runner makes.

One difference is acceptable: documented alias-to-snapshot resolution, where the alias you requested resolves to its specific snapshot. Any mismatch beyond that should fail the attempt loudly. Send such attempts to the `errors.jsonl` sidecar under a served-model mismatch failure class, so they stay out of the scored results.